**Q: A session of mine reported `rescheduling`, which my code doesn't handle. Is that a failure? What other values am I missing?**

It's a temporary state. In Claude Managed Agents (beta), `rescheduling` means that a transient error occurred and the retry happens automatically. Your code should handle four statuses in total:

- `idle`: the agent is waiting for input.
- `running`: the agent is actively executing.
- `rescheduling`: an automatic retry follows a transient error.
- `terminated`: the session has ended, through an unrecoverable error or through archiving.

There's no "completed" value, because a session that finishes its work returns to `idle`. With the Python SDK, where `session` is an existing session, you read the status like this:

```python
retrieved = client.beta.sessions.retrieve(session.id)
print(f"Status: {retrieved.status}")
```